A developer at a meal-planning service runs a proxy in front of the collector that receives Claude API traces. The collector restarts during deploys, and the proxy answers `404` while it is down. Traces from those minutes never show up.

Whether the Claude API tries again depends on how the OpenTelemetry span delivery failed. It retries later, a limited number of times, after:

* a timeout
* a connection, TLS or DNS failure
* an invalid address
* a `408`, `429` or `5xx` response

Any other failure gets no retry, and `404` falls in that group, as do `401` and `403`. The proxy should signal a temporary outage with a `5xx` status such as `503`, and signal overload with `429`, so that the API attempts the delivery again. Because the number of retries is limited, a long outage can still outlast them.